`ant-did` is a file in the application-data directory of Claude Desktop on third-party (3P). It contains the random device identifier, which the app generates for the device and OS user account the first time it launches in 3P mode. The value holds no name or email address. On macOS the file sits under `~/Library/Application Support/Claude-3p/`, on Windows under `%LOCALAPPDATA%\Claude-3p\`, and on Linux under `~/.config/Claude-3p/`.